No prompting is needed to keep an agent busy on an outcome in Claude Managed Agents (beta). After a rubric-graded goal is defined, the agent works on until the outcome is terminal, so telling it to "keep going" is something a client should leave out. Changing the direction of the work is a different need, and a client may do that mid-outcome if it chooses. The event for such a nudge is `user.message`.